**For a classic project, I can just grab the ID from the browser address bar, right?**

Not for classic projects. A classic claude.ai project, the kind that bundles chats, has an ID starting with `claude_proj_`, such as `claude_proj_01KGp4eZNug9ri4kE35RSppq`, and that isn't the ID shown in its claude.ai URL. To use it with the project tag endpoints of the Admin API (beta, Claude Enterprise), get the ID from a CSV export in claude.ai, the Analytics API or the Compliance API. If you pick the Analytics API, your Enterprise Admin API key needs the `read:analytics` scope. Copying from the URL does work for the other kind of project, one in the new projects experience, whose ID starts with `chan_`.